# How to stream each turn from the Python tool runner

This how-to uses the Anthropic Python SDK's tool runner, a beta helper that runs your tools and manages the request/response cycle with Claude. The goal is to see each turn's response incrementally instead of waiting for complete messages.

1. Define a tool with the `@beta_tool` decorator. Here `calculate_sum` stands for such a tool.
2. Add `stream=True` to the `client.beta.messages.tool_runner(...)` call. With that argument, the runner yields `BetaMessageStream` objects, one for each API call.
3. Loop over the runner to move from turn to turn, and loop over each stream to read its events.
4. After the inner loop, call `get_final_message()` on the stream to obtain the message accumulated for that turn.

```python
client = anthropic.Anthropic()
# calculate_sum is defined with @beta_tool
runner = client.beta.messages.tool_runner(
    model="claude-opus-5-6",
    max_tokens=1024,
    tools=[calculate_sum],
    messages=[{"role": "user", "content": "What is 15 + 27?"}],
    stream=True,
)

for message_stream in runner:
    for event in message_stream:
        print("event:", event)
    print("message:", message_stream.get_final_message())

print(runner.until_done())
```

The indentation shows the scope of each call. `get_final_message()` belongs to a stream and sits inside the outer loop, so it runs once per turn. The closing `print(runner.until_done())` is called on the runner itself, once, after the outer loop has finished. You do not have to assemble a turn's message from events by hand, since the stream object accumulates it. In Python, streaming is purely a matter of the request parameter: the same `tool_runner` function serves both modes.